**Stuck on `client_assertion` in the body for `/v1/oauth/par`. I'm building Sign in with Claude as a public client. Do I send an empty string, or generate a JWT somehow?**

Neither. A client assertion is a short-lived JSON Web Token that an identity provider issues so an app can authenticate, and a public client doesn't have one. Omit both `client_assertion_type` and `client_assertion` from the pushed authorization request and send the rest. In Python with `httpx`:

```python
response = httpx.post(
    "https://auth.claude.com/v1/oauth/par",
    json={
        "response_type": "code",
        "client_id": CLIENT_ID,
        "redirect_uri": REDIRECT_URI,
        "scope": "openid email",
        "state": state,
        "nonce": nonce,
        "code_challenge": code_challenge,
        "code_challenge_method": "S256",
    },
)
```

You also don't need a function that reads an assertion file. Sign in with Claude is prerelease (beta) software, and its parameters may change.